**Federation rules, one for each environment**

Federation rules are the Workload Identity Federation resources that let matching AWS identity tokens be exchanged for Claude API access tokens. Production, staging and development workloads should each have a distinct rule. A rule named `prod-inference`, for instance, stays limited to the production workload, and the other environments get rules of their own. The approach to avoid is widening a single `subject_prefix` until it covers all three environments.